**Q: We run Kubernetes already. My read is that putting a PVC under the agent pods in the Claude Agent SDK hosting cookbook gives durable sessions without touching `server.py`. Am I right?**

You are. One of the cookbook's two options for durable sessions is to mount a PersistentVolumeClaim (PVC) at `/data`, where `server.py` writes transcripts, in place of the pod's local disk. That works with `server.py` as-is. The gateway does need to play a part: it has to reattach the same PVC when a session returns. The cost of this approach is that each session becomes coupled to a volume in one zone.